A timing interceptor on your Anthropic SDK client can measure each request your application sends to the Managed Agents API. It records nothing for the calls to the model that an agent issues within its own loop, because it never sees them. That is the scope of SDK middleware with Managed Agents, where support is in beta on the Claude API, Claude Platform on AWS and Claude Models on Google Cloud (Anthropic managed).